**Syracuse University's donor report project for deans**

The donor report project at Syracuse University is one of the applications that the university's data and AI team built by connecting Claude to institutional data. Anthropic's case study on Syracuse described it as soon to be released. It gives deans access to donor reports filtered by geography and by giving history, and it delivers them in minutes. Getting the underlying data ready for the project took about three months of preparation.